Since October 6, 2026, according to Anthropic's announcement of that date, people on any paid Claude plan have had a way to use Claude from within a Google document, spreadsheet, or presentation. The release was a public beta, and it covered three Google apps: Docs, Sheets, and Slides. The add-on that provides this is named Claude for Google Workspace.